Ready to edit his Google Cloud organization policies, an administrator at a sports-statistics site first opens the Claude Console to see where a bucket gets linked. He finds the control, but the Google option can't be selected.

He should stop there. On Claude Platform, customer-owned storage for Enterprise Frontier Safeguards (beta) keeps a workspace's Sealed Safety Data in a bucket in your own cloud account, and the bucket is linked through **Connect storage**. That control is on the Data retention page of the Claude Console, with **Organization** selected at the top of the page.

Being able to select **Google Cloud Storage** under **Connect storage** is a prerequisite. When it can't be selected, contact your Anthropic account team before starting the first part of setup, which is the check of Google Cloud organization policies.